An internal-tools developer at a logistics firm, Dmitri, has upgraded the company assistant, but one old warehouse-lookup server now leaves it hanging at startup. A second old server replies to the first message with an error the assistant does not recognize. Neither can be rewritten this quarter.

Both behaviors identify legacy servers under the Model Context Protocol (MCP) stdio transport, specification 2026-07-28. The assistant's first message is the `server/discover` probe. When the server returns an error that is not a recognized modern JSON-RPC error, or does not respond within a reasonable timeout, the server is legacy. A client supporting both modern (per-request-metadata) and legacy versions then falls back to the `initialize` handshake. Dmitri adds a timeout to the probe and routes both cases to `initialize`. A recognized modern error such as `UnsupportedProtocolVersionError` stays out of that path, because it signals a modern server.